**What a Claude Code artifact is not for**

An artifact is a live, interactive page that Claude Code publishes from a session to claude.ai, and it suits output such as dashboards, annotated diffs, and side-by-side comparisons. It is the wrong choice for an internal tool that needs a backend. Deploy such a tool on your own infrastructure instead of publishing it as an artifact. Artifact pages also have constraints on what they can load, which are worth checking before you choose one.